Running a startup produces constant small tasks, such as reducing a dense investor memo to one sentence, checking a claim ahead of a board meeting, or working out what a long Slack thread means. For jobs like these, and for any question, rewrite, or quick brainstorm, a founder wants something fast and conversational that needs no setup. Anthropic's guide "The Founder's Playbook: Building an AI-Native Startup" sends this work to Chat rather than to Claude Cowork or Claude Code.